**Q: Getting 401 from the Claude API over plain HTTP. What are the basic causes?**

A 401 `authentication_error` means the API key is invalid or missing. Start with three possibilities:

- The request arrived with no `x-api-key` or `Authorization` header.
- The API key's format is invalid.
- The key has been revoked or deleted.

Inspect the outgoing request to confirm that a credential header is present, then compare the value with the key you intended to use. If a previously working key now fails with no code change, find out whether it was revoked or deleted. Should you be using an OAuth bearer token, it belongs in `Authorization: Bearer <token>`, since sending it via `x-api-key` also causes a 401. This error is not retryable.